For unit tests, a recruiting platform's engineer is building a fake server that imitates refusals of his host-rule edits. His first draft answers `409` for anything that feels like a clash: a duplicate, a locked rule, a full list. The real service disagrees on most of them.

He is imitating the Claude Tag API, a beta open only to Claude Enterprise organizations (header `anthropic-beta: experimental-claude-tag-2026-10-21`). His rules are domain entries, which allow or block hosts within a Bundle. Requests that change them fail with these statuses:

| Code | Status |
|---|---|
| `domain_already_exists` | `409` |
| `domain_read_only` | `400` |
| `domain_limit_exceeded` | `400` |
| `credential_host_restricted` on a domain entry | `400` |

Only the duplicate case gets `409`. Because three causes share `400`, his fake responses should set `error.details.error_code`, and the client under test should branch on that code.